Darnell, an engineer at a company on Claude Enterprise, watches a colleague hand coding jobs to Claude from a browser. He tries the same and can't start one, although his seat includes Claude Code.

His colleague is using Claude Code cloud sessions, which run on cloud infrastructure. They are available on Pro, Max, Ultra, and Team plans, and to Enterprise users with a seat that includes Claude Code, so Darnell meets the first condition.

A second condition applies when custom roles govern a user's access, as they do at his company. To start sessions on Anthropic's infrastructure from the browser, the apps, or the terminal, he also needs a role that has the cloud sessions permission. Darnell asks an Owner of the organization to add that permission to one of his roles at **Organization settings > Roles**.